**What Inference hooks do to a governed prompt**

Inference hooks, a beta for Claude Enterprise organizations from August 5, 2026, place the organization's own AI security server ahead of inference. A governed prompt in claude.ai, Cowork or Claude Code is held until that server returns an allow or deny verdict. The hook requests are signed, failure handling is configurable by the organization, and the compliance Activity Feed records every denial.